How wide should an `except` clause be in the Claude Python SDK? For a single status, use its own class in the `anthropic` package. For all 5xx responses, use `InternalServerError`. For any error response or an error event in a stream, use `APIStatusError`, whose `status_code` identifies statuses that have no class, 402 for example. Adding client timeouts and pre-response connection failures calls for `APIError`, which still misses a dropped stream. List narrow classes first.

```python
try:
    run_job()  # your code
except anthropic.NotFoundError: ...
except anthropic.InternalServerError: ...
except anthropic.APIStatusError: ...
except anthropic.APIError: ...
```